# How to Fill a Slide in a Skill Generated by ppt-template-creator

The `ppt-template-creator` skill, part of the financial-analysis plugin in Anthropic's `anthropics/financial-services` GitHub repository, turns a user's PowerPoint template into a reusable skill. The SKILL.md it generates contains python-pptx code for filling placeholders, the slots that a slide layout provides for text such as titles and body content.

**1. Set the title.** Loop over `slide.shapes`, skip anything without a `placeholder_format` attribute, and write to the shape whose type is 1, the TITLE type.

```python
for shape in slide.shapes:
    if hasattr(shape, 'placeholder_format'):
        if shape.placeholder_format.type == 1:  # TITLE
            shape.text = "Slide Title"
```

**2. Describe the body as tuples.** Each item is a `(text, level)` pair. Level 0 marks a section header and level 1 marks a bullet point.

**3. Write the body.** Locate the placeholder by its `idx`, take its text frame and clear the paragraphs already there. The first item goes into `tf.paragraphs[0]`, and every later item gets a new paragraph from `tf.add_paragraph()`. `[CONTENT_IDX]` stands for a value taken from the template analysis.

```python
for shape in slide.shapes:
    if hasattr(shape, 'placeholder_format'):
        idx = shape.placeholder_format.idx
        if idx == [CONTENT_IDX]:
            tf = shape.text_frame
            for para in tf.paragraphs:
                para.clear()

            content = [
                ("Section Header", 0),
                ("First bullet point", 1),
                ("Second bullet point", 1),
            ]

            tf.paragraphs[0].text = content[0][0]
            tf.paragraphs[0].level = content[0][1]
            for text, level in content[1:]:
                p = tf.add_paragraph()
                p.text = text
                p.level = level
```

**4. Leave bullet characters out.** None of the strings above begins with a typed bullet. The skill's "No manual bullets" rule has generated skills express hierarchy through `paragraph.level`, since the slide master handles the formatting.